The lift-pass app of a ski resort gets its bug fixes from a coding agent, and the developer switched that agent between Claude models without ever saying how hard each one should work. She assumed they all started at the same level.

That level is effort, a per-request setting on the Claude Platform that trades cost for intelligence, and its default differs by model. Among the models on Anthropic's internal agentic-coding benchmark, Claude Opus 5.5 defaults to `medium`, Claude Sonnet 5.5 and Claude Fable 5.1 default to `high`, and Claude Fable 5.2 defaults to `high` on the Messages API.

A swap from Claude Opus 5.5 to Claude Sonnet 5.5 with nothing specified therefore changes two things: the model, and `medium` to `high`. To isolate the model, she sets the same effort value explicitly on each run and writes it next to the result.